**Project middleware: `TracingTransport`, `Auth` and `event_hooks`**

`class TracingTransport(httpx.BaseTransport)` illustrates middleware that a project writes itself and plugs into its Claude API client. Under the `anthropic` Python SDK 1.x such a class is re-based onto `httpx2`, the fork of `httpx` that the SDK now uses:

```python
import httpx2

class TracingTransport(httpx2.BaseTransport):
    ...
```

`httpx.Auth` flows move in the same way, and so do the type annotations on callables registered as `event_hooks`. Switching just the top-level object passed to `Anthropic(...)` leaves the upgrade incomplete.